**Totals of the no-compaction baseline**

The no-compaction baseline in the Claude Cookbook tutorial on automatic context compaction (November 24, 2025) ran `claude-sonnet-4-6` through the Anthropic Python SDK's beta tool runner on 5 support tickets. Compaction, which swaps the conversation history for a summary, was switched off. The run took 37 turns. Summed over those turns, it used 204,416 input tokens and 4,422 output tokens, giving a total of 208,838 tokens. The input figure is cumulative: it adds the input of every turn together and is not the size of any single request.